An event-planning agent asks for a quick seat count and, in the same response, asks to pause for a slow venue quote. The developer's loop sleeps on every pause request, so the seat count sits undelivered for minutes.

The pause is the `wait` tool of async tools on the Claude Messages API, and holding it means leaving the call unanswered for a while. Two situations call for an immediate answer to `claude-opus-5-6` instead:

- The response also calls another tool. One message answers every call of a response, so holding would delay that tool's first result. A server tool call or an MCP connector call with no result counts as another tool.
- No call is running, so no result can arrive. Claude can call `wait` even then, once the tool is in `tools`.

Here the loop answers `wait` without a hold and sends the seat count in the same `user` message.